**single-cell-rna-qc: permissive filtering**

The single-cell-rna-qc skill belongs to the bio-research plugin in Anthropic's knowledge-work-plugins GitHub repository and performs quality control (QC) on single-cell RNA-seq data stored as `.h5ad` or `.h5` files. Its first best practice is to be permissive with filtering. The default thresholds are intentionally set to retain most cells, and the skill gives the reason: to avoid losing rare cell populations. The current default values can be viewed by passing `--help` to the skill's script, `scripts/qc_analysis.py`.